**Settings for a Zoom RTMS bot that runs in high-priority production**

For a high-priority production bot on Zoom Real-Time Media Streams (RTMS), more retries and shorter waits replace the defaults. Connection attempts double from 5 to 10, the retry delay drops from 5000 to 3000 ms, reconnect attempts rise from 3 to 5, the reconnect base delay halves to 1000 ms, and the keep-alive interval falls to its 3000 ms minimum. The RTMS bot example in the partner-built Zoom plugin for Claude labels this set of environment variables "aggressive".

```bash
# High-priority production bot (aggressive)
export RTMS_CONNECTION_MAX_ATTEMPTS=10
export RTMS_CONNECTION_RETRY_DELAY_MS=3000
export RTMS_RECONNECT_MAX_ATTEMPTS=5
export RTMS_RECONNECT_BASE_DELAY_MS=1000
export RTMS_KEEPALIVE_INTERVAL_MS=3000
```